**If the same name gets set on a builder and then passed to a `putAdditional` method, the later call overwrites the first one, doesn't it? I'm on the Anthropic Java SDK.**

You can't count on that. When a name is already set on the builder and you then pass it to a `putAdditional` method, the SDK can send both values.

Values that the client sets are a separate case: a `putAdditional` value can replace one of those, such as a header.

The methods in question, including `putAdditionalHeader()`, `putAdditionalQueryParam()`, and `putAdditionalBodyProperty()`, exist to add undocumented parameters to a Claude API request. Since they can duplicate or replace values, use them only with trusted input data, for security reasons.